A plant can quote one job twice, against two different sets of requirements, and send the customer both quotes if a revised request for quotation slips in unnoticed as a new inquiry. Preventing this means recognizing the revision and tying it to the earlier request, with no duplicate created. In the Claude for Manufacturing plugin, the customer-inquiry-intake skill has Claude make that link by setting `supersedes_rfq`.